**Decision record: our refunds agent stays on a session without async tools**

**Context.** Our support agent runs on Claude Managed Agents with three custom tools: an order lookup, an address check and a refund payment. Each returns within seconds. A colleague proposed async tools, the beta feature (select models) that lets an agent keep working and answering messages while tool calls run.

**Decision.** We will not enable async tools for this agent.

**Reasons.**

1. *The fit is poor.* Async tools suit a tool that runs for minutes while the agent has other work, like writing a release note during a deploy. All of our calls are short, and for that case a session without async tools is simpler.
2. *Our client depends on event order.* With async tools, a running call emits the same event types as in any other session, but events from the agent's other work can come between a call and its result. Our handler expects the result next.
3. *The refund tool is risky.* Safe use of async tools should be considered before building, above all when a tool makes a payment or a deploy, or when the application relies on approvals. Both conditions describe us, and we haven't done that review.

**Alternative set aside.** Async tools on the Messages API serve developers who run their own tool loop, which we don't.

**Recorded for a future review.** Async tools are not eligible for zero data retention (ZDR), except for self-hosted Managed Agents under Legacy ZDR. They are also not eligible for HIPAA, like every Managed Agents sub-feature. Sessions are stateful resources whose transcripts persist until deleted.

**Revisit when** we add a tool that runs for minutes.